# Decision guide: which lines get commentary under variance-commentary

The variance-commentary skill, in the month-end-closer plugin of Anthropic's anthropics/financial-services repository, gives Claude rules for deciding which lines need a comment and what to write when a movement can't be explained. A variance here is the difference between a line's current value and its prior-period or budget value.

**Is the line revenue, headcount cost or cash?** These three make up the "always comment" list. Claude flags them for commentary even if their variance falls short of the materiality threshold.

**Has the firm provided a materiality threshold?** The materiality threshold is the size of variance at which a line gets flagged. If the firm supplies a value, Claude uses that value. Otherwise the default applies, which is 5% of the line or a fixed floor, whichever is greater.

**Does the absolute variance reach the threshold?** A line is flagged when its absolute variance is at or above the threshold, so a variance exactly equal to the threshold counts. Because the test uses the absolute variance, a decrease can qualify just as an increase can.

**Must both tests pass?** No. Either condition is enough on its own: meeting the threshold, or appearing on the "always comment" list. A line that satisfies neither condition is not flagged by these rules.

**Does the data show why a flagged line moved?** If it does, Claude writes the driver, the sentence that explains the movement. Where the driver isn't clear from the data, the skill tells Claude not to invent one and to write this instead:

```
driver unclear — flag for controller
```